**What goes in the URL when I reveal a tunnel token?**

*I'm new to this. The path has a placeholder in the middle, and I'm not sure what to fill in or whether there are other parameters to add.*

There is one path parameter, `tunnel_id`. It is a string holding the ID of the tunnel, and those IDs look like `tnl_...`. In the Claude API's Tunnels API, the Reveal Tunnel Token path is `POST /v1/tunnels/{tunnel_id}/reveal_token`, so with the ID in a shell variable the full URL becomes:

```
https://api.anthropic.com/v1/tunnels/$TUNNEL_ID/reveal_token
```

The call returns that tunnel's connector token, which is a credential. Include the `anthropic-beta: mcp-tunnels-2026-06-22` header, since the Tunnels API is a research preview that may change without a deprecation period.